**Q: I'm new to structured output in the Claude Agent SDK for TypeScript. My run ended with `error_max_structured_output_retries`. How do I find out what was actually wrong with the output?**

Look at the result itself, as long as you are on version 0.3.260 or later. That release of the Claude Agent SDK for TypeScript changed `error_max_structured_output_retries` results to append the last error from the StructuredOutput tool, so the final failure is visible in the result. The same release made validation errors more specific. They name the offending key, the allowed values, and the actual length or count. With those details you can see which key failed validation and how its value differed from what was allowed.